"Pricing" is the name of the Claude Platform page that lists prices for Claude models in full, with batch discounts and prompt caching rates included. Its URL is https://platform.claude.com/docs/en/about-claude/pricing. The figures for a single model show what kinds of rates are involved: Claude Sonnet 5 costs $2 per million tokens (MTok) of input and $10 / MTok of output, $2.50 / MTok for a 5-minute cache write, $4 / MTok for a 1-hour cache write, and $0.20 / MTok for a cache read. Batch API requests on that model are discounted 50% on input and output.